**Hearing about a new vulnerability when it appears**

Marcus is on call for a food delivery service. He refreshes the security dashboard several times a day in case something new has been reported, while the rest of his team lives in Slack and plans work in Jira.

A webhook in Claude Security solves this. Claude Security, in beta on Enterprise plans, continuously watches codebases and records each vulnerability as a finding. A webhook pushes events out to another system so that nobody has to go looking. Marcus creates one under Claude Security settings, and it sends new-finding events into his own systems, such as Slack or Jira. When Claude Security adds a finding, the event reaches the tool he connected, and he can stop reloading the dashboard to check for new ones.